**Why Cowork isn't held to a Claude Code model list**

An Owner on an Enterprise plan may limit models through Claude Code's server-managed settings and then find that Cowork isn't bound by that limit. Switching between one organization-wide configuration and per-group configurations won't change the outcome. On Enterprise plans, whichever of those two modes is active, claude.ai leaves Cowork out when it comes to an `availableModels` list from server-managed settings.